**How to set up the Zoom plugin for Claude and find its Cobrowse SDK error guidance**

These steps apply to the partner-built Zoom plugin in the GitHub repository anthropics/knowledge-work-plugins, a Claude plugin for planning, building, and debugging Zoom integrations.

1. Install the `partner-built/zoom-plugin` directory as a local Claude plugin. Its manifest is `.claude-plugin/plugin.json`, and the bundled Zoom MCP connectors are defined in `.mcp.json`.

2. Before using the bundled MCP servers, export bearer tokens for whichever Zoom surfaces you want Claude to use:

```bash
export ZOOM_MCP_ACCESS_TOKEN="your_zoom_user_oauth_access_token"
export ZOOM_DOCS_MCP_ACCESS_TOKEN="your_zoom_docs_mcp_access_token"
export ZOOM_WHITEBOARD_MCP_ACCESS_TOKEN="your_zoom_user_oauth_access_token"
```

3. Note the slash workflows, which are explicit commands implemented as skills under `skills/`. For a broken Zoom integration in general, the plugin provides `/debug-zoom`, its triage workflow. The `/start` workflow takes a Zoom app idea and routes it to the right product and build path.

4. When the error comes from Zoom's Cobrowse SDK, look at `skills/cobrowse-sdk/troubleshooting/error-codes.md`, the error codes troubleshooting page of the `cobrowse-sdk` skill. It directs Claude to map error behavior from two inputs: official API guidance and startup diagnostics.

5. Follow the two links on that page. One leads to an Error Codes Reference, and the other, labelled "API (official)", leads to the official API documentation. The troubleshooting page holds only its one-line instruction and these two links, so the individual Cobrowse SDK codes are not defined there.